**Review of a cost-search plan**

A teammate proposed the following plan for reducing the cost of a Claude-powered app, with quality measured on the app's eval. "Incumbent" means the best configuration so far, and a "cell" is a pairing of model and effort level.

> 1. Run eight prompt-editing rounds on each model.
> 2. Lower effort, then check that the cases that failed last time now pass.
> 3. After the model×effort walk settles, probe the remaining cells for safety.

**Step 1.** Eight rounds is roughly double the limit. Cap prompt rounds at about 3-4 per model. The gains show up in rounds 1-2, so the later rounds in this plan would be unlikely to add savings.

**Step 2.** This check assumes that reduced effort fails the same cases every time. It doesn't: the failures shift from run to run, because shallower thinking fails wherever the margin is thin. Tracking last run's failures tells us little about the next run's.

**Step 3.** Please remove this step. The walk has its own ending: once no unprobed cell projects below the incumbent's cost and the extension trigger (the condition for extending the walk) is quiet, the incumbent stands as the result. Probing beyond that point "to be sure" isn't warranted. If the worry is that we lack a view of quality outside the walk, the declared quality-reference cell is the sanctioned way to pay for that information.